A team with little incident history can run out of unseen incidents to test its triage playbooks against. Anthropic's oncall-kit does not let such a team retest on incidents the playbooks have already seen; it moves to shadow, running the alert-watch routine in review-only mode. Before that point, a failed replay leads to human-reviewed playbook diffs and another run on fresh holdouts, and the pass bar is never lowered. These failure rules belong to the Phase 3 (Validate) gate of the `oncall-setup` skill.